`[]anthropic.ToolUnionParam{{OfTool: &addTool}}` is the expression that makes a custom tool acceptable to a Claude request in the Go SDK. Here `addTool` is an `anthropic.ToolParam`, the `&` takes its address, and `OfTool` is the union field that stores the pointer. The wrapping is required because `Tools` on `anthropic.MessageNewParams` holds `anthropic.ToolUnionParam` values.

```go
tools := []anthropic.ToolUnionParam{{OfTool: &addTool}}

resp, err := client.Messages.New(context.Background(), anthropic.MessageNewParams{
    Model:     "claude-opus-5-6",
    MaxTokens: 16000,
    Messages:  messages,
    Tools:     tools,
})
```